# Side by side: building a Claude request in C# and in Go

Developers who move between the Anthropic C# and Go SDKs express the same Messages API request with different names. Both fragments below ask `claude-opus-5-6` one question with max tokens set to 1000.

The C# version relies on `using Anthropic;` and `using Anthropic.Models.Messages;`:

```csharp
var client = new AnthropicClient();

var message = await client.Messages.Create(new MessageCreateParams
{
    Model = Model.ClaudeOpus5_6,
    MaxTokens = 1000,
    Messages = [new UserMessageParam { Content = "What is a haiku?" }],
});
```

The Go version imports `github.com/anthropics/anthropic-sdk-go/v2`, along with `context` and `log`:

```go
client := anthropic.NewClient()

message, err := client.Messages.New(context.Background(), anthropic.MessageNewParams{
	Model:     anthropic.ModelClaudeOpus5_6,
	MaxTokens: 1000,
	Messages: []anthropic.MessageParam{
		anthropic.NewUserMessage(anthropic.NewTextBlock("What is a haiku?")),
	},
})
if err != nil {
	log.Fatal(err)
}
```

The method is `Messages.Create` in C# and `Messages.New` in Go, where a context comes first and an error comes back to be checked. The parameter types are `MessageCreateParams` and `anthropic.MessageNewParams`. C# names the model `Model.ClaudeOpus5_6`, whereas Go writes `anthropic.ModelClaudeOpus5_6`. For the user turn, C# assigns a string to the `Content` of a `UserMessageParam`; Go nests a text block inside `anthropic.NewUserMessage`.

Authentication looks alike in both, since neither constructor receives an argument. When `ANTHROPIC_API_KEY` is set, the SDK reads it. Otherwise the SDK uses the credentials from signing in with the `ant` CLI through `ant auth login`. Python's `anthropic.Anthropic()` and TypeScript's `new Anthropic()` are likewise called empty.